**I thought read calls never appeared in the Activity Feed, but a plugin-related event turned up after my script ran. Which reads get recorded?**

Among Plugins API reads, the feed can record exactly one: downloading a plugin's files from a member's personal marketplace. The event is `claude_plugin_archive_accessed`. Listing or retrieving plugins, versions and marketplaces isn't recorded, and neither is listing installation settings or shares. If that's the event you found, check whether the script downloaded files from a personal marketplace. Reads through the Connectors API (in beta for Claude Enterprise organizations, unavailable with HIPAA readiness enabled) record no activity at all. Both APIs are part of the Admin API, and viewing the feed requires `read:compliance_activities` or `read:org_audit`.